# Questions and answers: new thread or same thread in Claude Tag?

Claude Tag sessions run in Slack threads, and the right place to retry depends on what went wrong.

**An admin just applied a connector to our channel. Where do I test it?**
Test in a new thread, or stay in the existing thread and ask Claude to use the service by name. For confirmation, ask `@Claude what can you access from this channel?` in a new thread and check that the service is listed.

**A GitHub repository is granted to the channel, but Claude says it can't find it. What comes next?**
Open a new thread before checking anything further, because a new thread picks up every configuration change. Ask Claude to read a file from the repository. If the grant is in place, that request works there.

**Is the code in the session as soon as the repository is granted?**
No. The grant makes the repository available to clone, and the code doesn't enter a session until a request names the repository.

**Claude posted "I hit an authentication error and couldn't finish this turn." Should I start over?**
Not at first. The requester should mention Claude in the same thread after a few minutes, and the session continues from where it stopped.

**What if that error returns on every retry?**
Check the channel's GitHub repository access, then start a new thread. If access is correct and the message still recurs, contact Anthropic support at https://support.claude.com with the channel and the time it happened.